**Repositories requests on our Claude Tag Bundle keep returning 503. What should I check on the GitHub side?**

Look at each GitHub organization in the Bundle and confirm that none of them blocks Claude's GitHub App. An IP allowlist is one way such a block happens. Stop retrying while you investigate.

The Claude Tag API (beta, Claude Enterprise only) has one other known cause of a lasting `503`: an organization that stores data outside the US gets it whenever it adds a repository or plugin, or adds or updates a credential or domain entry. Your Anthropic account team can tell you if that describes you. When neither explanation fits, contact support.